A retired teacher on Claude's Free plan clicked "Export data" under Settings > Privacy and expected a file to start downloading. Nothing appeared in the browser, and the inbox he checks daily stayed empty.

A Claude data export arrives as a download link sent by email after the export has been processed, and there may be a small delay while it is generated. The message goes to the address associated with the Claude account. If he signed up with an older address, that is the mailbox to check. When the email comes, he must be signed in to his Claude account to download the data through the link, so opening it in a browser where he is signed out won't get him the file until he signs in.